`Aggregate()` turns a Claude API stream into its final `Message` in the C# SDK, without any loop in the application's code. It suits the case where the finished content, tool inputs, stop reason and usage are all that matter and no event needs separate handling. Code that must also react to events should collect them with an aggregator instead, because each pass over a stream sends a new request.

```csharp
// parameters is a MessageCreateParams
Message result = await client.Messages.CreateStreaming(parameters).Aggregate();
```